The four analyses in a portfolio performance review with Claude each give a different perspective on the holdings. Weighted returns show overall portfolio performance across different time horizons. Benchmark comparison, which in Claude Academy's example uses the NASDAQ-100 index, reveals alpha generation. Earnings surprise analysis indicates execution quality. Valuation assessment, done in the example by comparing each stock's forward P/E to its 5-year average, identifies potential rebalancing candidates.